MCP tunnels on Claude Platform (research preview) protect every request with three independent layers. Outer mTLS between Anthropic and the transport provider, with IP validation, guards against unauthorized clients reaching the tunnel. Inner TLS from Anthropic's back end to your proxy guards against payload inspection by the transport provider or any network intermediary. OAuth on each Model Context Protocol (MCP) server guards against unauthorized use of MCP tools by authenticated tunnel traffic.